A developer is building a code review bot in C#. Halfway through a session, the team lead flips a setting that says all suggestions should now carry type annotations. The first attempt rewrote the bot's opening instructions on every turn, which made it look as though the rule had existed from the start.

The Claude C# SDK supports a mid-conversation system message for this. The new instruction goes into the `Messages` list as a `SystemMessageParam`, at the point in the conversation where it begins to apply. The top-level `System` parameter, which holds the original instructions, stays exactly as it was.

```csharp
messages.Add(new UserMessageParam { Content = "Now review the calling code." });
messages.Add(new SystemMessageParam { Content = "From now on, include type annotations." });
```

Here `messages` is the `List<MessageParam>` passed as `Messages` to `client.Messages.Create`. The next request sends the longer list and the unchanged `System` value.